**I assume I have to get my service running before the NightVision plugin can produce an OpenAPI spec for it. True?**

No running application is required. The API Discovery skill in the NightVision plugin, listed in the Claude plugin marketplace, extracts OpenAPI specifications from source code through static analysis. It works across Python, Java, JavaScript, C#, Go and Ruby frameworks. The skill can also diff specs to detect breaking API changes. To try it, prompt with "Extract an OpenAPI spec from this codebase" or invoke `/api-discovery` directly.